A private equity associate reads that a company with $45m of revenue was bought for $436m, "at 9.7x revenue". She needs to know whether that ratio is right before it goes on a slide of comparable deals.

Dividing settles it, and `calculation-standards.md`, a reference file in the pitch-deck skill of Anthropic's Pitch Agent plugin (anthropics/financial-services), shows which way to divide. EV means enterprise value, and EBITDA means earnings before interest, taxes, depreciation and amortization.

```
EV/Revenue Multiple = Enterprise Value ÷ Revenue
Implied EV = Revenue × Multiple

EV/EBITDA Multiple = Enterprise Value ÷ EBITDA
Implied EV = EBITDA × Multiple
```

The file's checklist warns that a multiple is EV ÷ metric, not the reverse. Its worked example uses the same deal:

```
Verify: 436 ÷ 45 = 9.69 ≈ 9.7x ✓
```

The claimed 9.7x checks out once rounded to one decimal.